An auction house splits cataloguing among helper agents, one per lot. A consignor uploads a condition report that can't be processed, and all of that helper's background price lookups end at once.

This is expected in Claude Managed Agents (beta, header `managed-agents-2026-04-01`) with async tools, where agents do their work through scripts that make tool calls. When the Messages API can't accept an image, a document, a URL or a file on a subagent's thread, the result can be an `exhausted` error: a `session.error` event whose `retry_status` has the type `exhausted`. The server then ends that thread's scripts and closes their calls.

Each closed call gets a result with `is_error` set to `true`, and an answer sent for it has no effect on the call. The rule is specific to subagent threads. On the primary thread, an error about such content is a stop instead.